# Pairing session: what would enforcement cost us?

Two engineers discuss the Claude API's prefix check, which tests whether the conversation before a replayed `thinking` block has changed.

**Ines:** We have sent the `thinking-binding-controls-2026-08-01` beta header for a week and quality looks the same. Enforcement must be free.

**Tomas:** That week found edits, but it enforced nothing. With only the header, a request that gets no error records its failures as `thinking_mismatch_allowed` and keeps all its blocks. To see the cost, set `prefix_mismatch_behavior` under `block_binding`. Use that exact name, the only documented one.

**Ines:** Then I will replay the captures with `"drop_block"` on my personal organization's key.

**Tomas:** Use a key from the organization that produced them. With another organization's key the blocks are dropped undiagnosed, and you learn nothing about our harness.

**Ines:** And I report entries per request?

**Tomas:** A stale block fails again with each later request, so that number only rises with length. Report conversations with a first break and the turn where it happened. While `"drop_block"` is on, also count the responses in each session whose `input_transformations` includes a `prefix_binding_mismatch` entry.

**Ines:** If every request succeeds, why not leave it enabled?

**Tomas:** The edit would still be there. Dropping invalidates the prompt cache from the first dropped block onward, Claude can spend extra output tokens reworking reasoning that it can't read, every turn if we change something every turn, and quality and latency can be affected. It is for measuring, a recorded stopgap or a planned drop, after evals on our workload. A recurring edit in our code gets fixed.